Support engineers at a code review product often get the same question from an enterprise customer's IT team: "Which of our buckets do you have registered?" One developer wants a short Python script that answers it from the customer's user profile ID.

For customers on Enterprise Frontier Safeguards (EFS) with a customer-held bucket, the Claude Admin API calls registered buckets External Storage. The Anthropic Python SDK exposes the list under its `beta` namespace:

```python
client = anthropic.Anthropic()

storages = client.beta.organization.external_storage.list(
    user_profile_ids=["uprof_011CZkZCu8hGbp5mYRQgUmz9"],
)

for storage in storages:
    print(storage.id)
```

The `user_profile_ids` argument is a list of up to 10 IDs, and here it holds the one customer being asked about. The loop goes through the returned entries and prints each one's `id`. The call corresponds to `GET /v1/organizations/external_storage` and needs a credential that authenticates to the Admin API.